Invoiced billing means that Anthropic invoices your organization for its API usage. For a Linked billing app in the Claude Platform OAuth beta, it removes Anthropic's app review in two places. The app isn't reviewed when you publish it, and once it's live, no change starts a review. That includes edits to the name, logo, homepage, or redirect URIs, which send other organizations' live apps to review.